# Single agents and agent teams: a comparison from Anthropic's 2026 Agentic Coding Trends Report

Trend 2 of Anthropic's 2026 Agentic Coding Trends Report is titled "Single agents evolve into coordinated teams." It predicts that organizations in 2026 will be able to harness several agents acting together on levels of task complexity that were difficult to imagine a year earlier. The forecast is that multi-agent systems will replace single-agent workflows and maximize performance gains through parallel reasoning across separate context windows.

In the single-agent design, a developer works with one agent that processes tasks sequentially through one context window. In the multi-agent hierarchical design, the developer directs an orchestrator agent, which is responsible for task decomposition, work distribution, result synthesis and quality control. Four specialists work under it in parallel, each with dedicated context: architecture and design, implementation and coding, testing and validation, and review and docs. The orchestrator then synthesizes their results into integrated output.

The report sets out the performance impact of each design as follows.

| Single agent | Multi-agent teams |
|---|---|
| Sequential bottlenecks | Parallel processing |
| Single perspective, blind spots | Diverse views catch issues |
| Context window limits scope | Distributed context capacity |
| General-purpose reasoning | Role-specific specialties |
| Minutes-to-hours tasks | Days-to-weeks projects |

The last row connects to Trend 3, "Long-running agents build complete systems." According to the report, early agents took on one-shot jobs lasting a few minutes at most, such as a bug fix, a function or a test. By late 2025 they were producing full feature sets over several hours. For 2026, the report predicts agents that work for days at a time and build entire applications and systems, with minimal human intervention focused on strategic oversight at key decision points.